To find out which part of a board a colleague is viewing, follow them as they move around it. That option exists because several people can work on the same board live, each able to rearrange its contents. This teamwork takes place in Claude Whiteboards, the beta feature in which a team and Claude think through ideas on one shared board.